`"program_error"` ends a Claude Managed Agents (beta) dynamic workflow run when the workflow is found, after its start, to break a rule for workflows that is not a limit. Its counterpart `"unknown_error"` ends a started run that goes over one of the server's other, unlisted limits. Both are `result.error.type` values, and each follows a `workflow_run.error` event. A workflow that the server refuses at the start is a different case: it gets a `workflow_run.error`, and no run is created.